**Missing `post-session` hooks and slow requeues after a restart**

After restarting a Claude Code self-hosted runner, you may find that the `post-session` lifecycle hook never ran and that sessions took a few minutes, or longer, to be requeued by the control plane. Both symptoms follow when the host kills the runner mid-work, which leaves it no chance to deregister. One cause is a stop timeout (`terminationGracePeriodSeconds` on Kubernetes, `stop_grace_period` on Docker Compose) that expired during the wait set by `--drain-wait-sec`. The self-hosted environments these runners serve are a public beta offered on Team and Enterprise plans.